Slugs in the `inbound/` directory of the litigation-legal plugin (Anthropic's anthropics/claude-for-legal repository) are the names of the folders that hold each piece of incoming legal correspondence. They follow the convention `[type]-[sender-short]-[yyyy-mm]`. The folder's README gives four illustrative examples:

```
demand-rec-acme-2026-04
subpoena-smith-v-us-2026-04
regulator-ftc-inquiry-2026-04
preservation-vendor-2026-04
```

Here `demand-rec` marks a demand letter received, `subpoena` a third-party subpoena, `regulator` a regulator inquiry, and `preservation` a preservation letter received.